One route to a Pro subscription in Claude for Android passes over the step where monthly or annual billing is picked and moves directly to the payment instructions. It applies when Settings does not show the "Want more Claude?" card but a different one. The user taps the button beginning with "Get Pro plan," found on the card named "Claude Pro."